**HIPAA-ready configurations and Claude artifact features**

In an organization with a HIPAA-ready configuration, Claude Docs, Slides, Design, Data, and Motion (beta) can be turned on by an Owner in Organization settings > Artifacts, once the terms are accepted. The organization's Business Associate Agreement (BAA) doesn't cover these features, so protected health information (PHI) has to stay out of them.